**Where to find amounts, fees and customers in PayPal data**

A PayPal transaction's gross amount sits in `transaction_info.transaction_amount.value`, and a positive value there is money coming in. The fee PayPal charged is a negative number in `transaction_info.fee_amount.value`. The time of the transaction is in `transaction_info.transaction_initiation_date`, its ID is in `transaction_info.transaction_id`, and the customer email that helps with matching is in `payer_info.email_address`. The month-end-prep skill's settlements reference, in Anthropic's Small Business plugin, lists these among the key fields of the Transaction History or Settlement report that the PayPal connector returns.